**Before my team relies on it, I'd like to know what process Claude follows when it uses the Zoom plugin's plan-zoom-integration skill. Can you walk me through it?**

The plan-zoom-integration skill, part of the partner-built Zoom plugin in Anthropic's knowledge-work-plugins repository, lays out a six-step workflow for planning a Zoom integration:

1. Capture the target user flow and the success criteria.
2. Choose the correct Zoom surface and the supporting services.
3. Define the auth requirements, scopes, and account assumptions.
4. Break the implementation into phases.
5. Call out the hard risks early.
6. End with the smallest deliverable that proves the architecture.

The sequence begins with what users need to do, settles the product and auth choices next, and only then turns to phasing and risk.